**Deciding when to stop reading a Claude Managed Agents session**

An idle session is not always a reason to stop listening, so a client that exits on every idle event exits too early. For a session (one agent run) in Claude Managed Agents, two conditions end the client's loop over the event stream. One is termination, signaled by `session.status_terminated`. The other is going idle for any reason except a required action, which appears as `session.status_idle` with a `stop_reason` that isn't `requires_action`.